**Canvas API: advantages and disadvantages**

The Canvas API, the Zoom Video SDK path where the SDK renders to your window on Windows, gets six advantages in the partner-built Zoom plugin in Anthropic's knowledge-work-plugins repository. The plugin credits it with the best quality through hardware-accelerated rendering, no artifacts, simple code (3 lines to subscribe), better performance because there is no CPU-intensive YUV conversion, automatic scaling as the SDK handles window resizing, and built-in aspect ratio handling. It also lists three disadvantages: no access to raw frames, no custom effects, and no processing of video for AI/ML.